# True or false: file behavior on self-hosted Claude Managed Agents

Each statement concerns the Files API on a self-hosted Claude Managed Agents server, where it is in preview.

**1. A client can download any file that it can list.**
False. Uploading, listing, reading metadata and deleting are all supported, yet an upload can't be downloaded again.

**2. Nothing at all can be downloaded.**
False. When sandbox copying is on, files that an agent writes under `/mnt/session/outputs` are available for clients to download.

**3. The client has to explain the output directory to the agent.**
False. The server informs the agent about `/mnt/session/outputs`.

**4. An agent can overwrite a file that was attached to its session.**
False. A file attached as a session resource shows up under `/mnt/session/uploads`, and it is read-only in that location.

**5. Referencing a file in a message puts it in front of the model.**
True. When a message uses a file in an `image` block or a `document` block, the server adds the file to that session's model requests.

**6. A staging server built from a copy of the production database can safely share the production file store.**
False. The file store is the bucket or directory that holds each file's contents, and a server running on a database copy can delete the files in it. Grant access to one deployment only.

Statements 1 and 2 describe one distinction from both sides: what a client sent in stays undownloadable, while what the agent produced in the outputs directory can be fetched.